**I keep finding MCP server tutorials that import from paths like `@modelcontextprotocol/sdk/server/mcp.js`. How do those map to v2 of the TypeScript SDK?**

Those paths belong to v1. The SDK v2 guide in the mcp-builder skill of Anthropic's anthropics/skills repository warns that most published examples and training data show v1 code, and it says to translate that code before use. Two import paths change: `@modelcontextprotocol/sdk/server/mcp.js` becomes `@modelcontextprotocol/server`, and `@modelcontextprotocol/sdk/server/stdio.js` becomes `@modelcontextprotocol/server/stdio`. In a v2 file the imports look like this:

```typescript
import { McpServer } from "@modelcontextprotocol/server";
import { serveStdio } from "@modelcontextprotocol/server/stdio";
```

The guide also says that a v2 server should contain no imports from `@modelcontextprotocol/sdk/...` at all.